**There's a plugin in Claude Code I don't remember installing. How do I find out where it came from?**

Read its id. Every Claude Code plugin is identified as `<name>@<origin>`, and you can see these ids in settings files or by running:

```
claude plugin list --json
```

The text after the `@` says where Claude Code found the plugin. A marketplace name means you installed it from that marketplace. `inline` marks a plugin loaded for one session only, for example through `--plugin-dir`. `skills-dir` means it was saved under `~/.claude/skills/` or the project's `.claude/skills/`. `synced` means you or your organization turned it on for your claude.ai account. `builtin` means it is part of Claude Code itself.